**Triage exercise: which proposals earn a hill-climbing round?**

A travel company is improving its Claude-powered booking assistant with `/claude-api hillclimb`, a loop that applies one change per round and reruns a fixed eval. The approved plan includes a scope table whose two columns show at a glance which files and knobs the loop may alter:

| will change | won't touch |
|---|---|
| system prompt, tool descriptions, `effort`, confirmation messages shown to travelers | pricing code |

The plan also commits to spending rounds only on changes that can show above the eval's noise floor, the run-to-run variation in scores. Decide on each proposal before reading its verdict.

**A. Replace "be brief" with "be concise" in the system prompt.** Skip it. A reworded line is too small to be worth a round.

**B. Add a rule about asking for missing travel dates.** Run it. A new rule is the size of change the plan allows, as is a rewritten section.

**C. Adjust rounding in the pricing code.** Skip it. That code sits under "won't touch."

**D. After a system prompt round, try `effort` next.** Run it. Early rounds deliberately vary the lever, across tool descriptions, the system prompt and `effort`, to discover where the headroom lies.

**E. Rewrite the confirmation messages.** This is in scope and large enough, but travelers read the text. For customer-facing copy, the recommended arrangement is to present each round's diff for a yes or no ahead of the run, in place of the default of applying first and reviewing afterward. The same recommendation covers legal, medical or regulated content, and anything the owner has said a human must own.